A Messages API app that rewrites its `system` prompt, alters `tools`, or modifies an earlier message can receive a "bound to a different conversation" 400 error on Claude Opus 5.6. The error is the default result when the request also returns a thinking block whose preceding content has changed. Claude Opus 5.6 expects history to grow only at the end, and the mechanism that enforces this append-only rule is called the prefix check.